**`sshHostAllowlist` and credentials already on a host before an update**

`sshHostAllowlist` is the managed configuration key that decides which SSH hosts users of Claude Desktop on third-party (3P) can connect to. It is also one of two ways to stop pre-existing credentials from being used after an update to 20.12914.0 or later. Where the configured credential kind uses an AWS or Google sign-in on the host, new SSH remote sessions take credentials that were on the host before the update and use them as they are. Leaving the host off `sshHostAllowlist` prevents that, and so does having a launcher start Claude Code on the host.